**Client authentication in a Python revoke call**

Client authentication identifies your app to `auth.claude.com` when your back end revokes a Linked billing connection (Claude Platform OAuth, beta). In this Python example it's a JWT client assertion, read from the file named by `CLIENT_ASSERTION_FILE`. The `httpx2` package ships with the Anthropic SDK.

```python
import os
from pathlib import Path

import httpx2

response = httpx2.post(
    "https://auth.claude.com/v1/oauth/revoke",
    json={
        "connection_id": "ocon_01HV9Z",
        "client_id": "clid_01ABcDeFgHiJkLmNoPqRsTuV",
        "client_assertion_type": "urn:ietf:params:oauth:client-assertion-type:jwt-bearer",
        "client_assertion": Path(os.environ["CLIENT_ASSERTION_FILE"]).read_text().strip(),
    },
    timeout=10,
)
if not response.is_success:
    raise RuntimeError(f"Revoke failed: {response.status_code} {response.text}")
```